Amara, a QA tester, has been handed `video.yuv`, a file of unprocessed frames that a teammate's bot captured from a Zoom meeting. She needs to watch it and then share a version in an ordinary format.

The Raw Recording guide in the Zoom plugin, a partner-built Claude plugin in Anthropic's knowledge-work-plugins repository, gives a command for each job. `ffplay` plays the raw YUV video, and `ffmpeg` converts it to MP4 with the `libx264` encoder. Both commands state the frame size, the pixel format `yuv420p` and the input format `rawvideo`:

```bash
ffplay -video_size 640x360 -pixel_format yuv420p -f rawvideo video.yuv

ffmpeg -video_size 640x360 -pixel_format yuv420p -f rawvideo -i video.yuv -c:v libx264 output.mp4
```

The value `640x360` is an example. The guide says to adjust the dimensions to match the actual output, so Amara should ask her teammate what width and height were captured.